**`thread.append(...)`: staged content outlasts a refusal**

`thread.append(...)` (C#, Go: `thread.Append(...)`; PHP: `$thread->append(...)`) adds messages to the SDK thread helper without sending them. On Claude message threads (beta), such messages stay staged when a response ends with `stop_reason: "refusal"`, and so do messages supplied when the helper was created. They go out in the create request that the next turn sends. If one of them caused the refusal, take `thread.params` (C#, Go: `thread.Params`; Java: `thread.params()`; PHP: `$thread->params()`), remove that message, and start a new thread.